**Questions and answers on Rocket's use of Claude**

*How widely was Rocket used?* Anthropic's case study of Rocket, the single-prompt website generator, put the number of users who had built on it at more than a million. It also reported that people who had iterated for 10 or more hours in other AI tools to get something passable could reach that point on Rocket with a single prompt.

*Why did Rocket keep using Claude when its designs needed improvement?* CEO and co-founder Vishal Virani pointed to the output the team had already seen: "The code quality is up to the mark, very low hallucination—we didn't want to compromise on our solutioning depth by switching to another model." Rocket had built on Claude Sonnet 4 from the beginning.

*How did the team learn which Claude model to use for what?* Virani started in Claude's chat interface, giving the same basic prompt to different models. That showed him which model suited which query and when deep thinking mode should be on or off. The team later moved to the API and created an internal evaluation tool for running permutation combinations of model settings, scoring results side by side and vetting code quality.

*What was Rocket building next?* Users had asked for revamps of their existing websites. The team was developing a feature that takes a URL plus constraints, such as preserving the copy but updating the layout or keeping SEO intact but redesigning the visuals, and rebuilds the site to match.

*Was Rocket using the Agent SDK?* It was experimenting with Anthropic's Agent SDK for future capabilities, but those plans were at an early stage. Virani said, "We are using almost everything in the Anthropic system. We don't want our users to have the cognitive load of putting more and more prompts to get the result."